**Could you walk me through the JSON that starts a session in Claude Managed Agents? I'd like to know what goes in and what I get out.**

You post to `/v1/sessions`, and a typical body has three fields. `agent` points at an agent you created beforehand, here as an object with its ID and version. `environment_id` names the environment. `async_tools` is set to `{ "type": "enabled" }`.

```bash
curl -X POST https://api.anthropic.com/v1/sessions \
  -H "Content-Type: application/json" \
  -H "x-api-key: $ANTHROPIC_API_KEY" \
  -H "anthropic-version: 2026-10-21" \
  -H "anthropic-beta: managed-agents-2026-04-01" \
  -d '{
    "agent": { "type": "agent", "id": "agent_abc123", "version": 1 },
    "environment_id": "env_abc123",
    "async_tools": { "type": "enabled" }
  }'
# -> { "id": "sesn_abc123", ... }
```

The response's `id` is the session ID, which looks like `sesn_abc123`. Substitute your own agent and environment IDs, and keep the `anthropic-beta` header, since Managed Agents is in beta.